Defining requirements jointly and building a roadmap for a Claude Code rollout is work that some organizations hand to engineering, information security and governance representatives acting together. As of May 14, 2026, Anthropic said the smoothest deployments it had seen were at organizations that set up such a body early on. Its article on large codebases calls these bodies cross-functional working groups.